**Two checks for a reused status line script**

A script that substitutes 0 for an absent cost, or that depends on input beyond `session_id`, `model`, and `cost`, needs review before it runs as the status line program in Claude Desktop on third-party (3P). Those three fields are all the desktop app sends, and it omits `cost` when there is no value. The totals may not agree across products either; `/clear` is one case where the desktop app's sum can end up different. Both checks apply to scripts written for Claude Code's status line, which supplies many more fields and includes `cost` every time.